A bench biologist, a computational researcher or a clinical scientist who has never used AI can still take a course aimed at working life scientists, because it assumes no AI experience. Lessons last between 2 and 7 minutes, and the majority have the learner practice directly in Claude. That course is Claude Academy's AI Fluency for Scientists, which is in beta.